During triage, Claude may come across a symptom that no alert caught or discover a correlation. Anthropic's On-Call Kit judges whether such a finding is page-severity against the team's written paging criteria, and CLAUDE.md rule 3a requires each page or no-page decision to be logged. The same criteria supply the values for deterministic rules that Claude proposes, whether starter rules for a new service or tuning after an incident. Detection itself never passes through Claude, because deterministic alerts always go straight to humans. All of this is set out in the paging policy of ONCALL.md.